An insurance company has changed how it counts open claims, and the query that the data team approved last quarter no longer reflects the official definition. The team's lead wants it to stop appearing as approved.

She removes the certification in Claude Data. Certified queries, a beta feature, are the official queries that a data team has approved, and charts built on them carry a badge. To remove a certification herself, she edits the chart's query, turns off "Certify query," and clicks "Save." The effect reaches beyond the chart she has open: dashboards that use that query lose their certified badge. Certified queries are on by default on Team plans and off by default on Enterprise plans.